**Q: Two of our Claude Managed Agents use the same model, Claude Sonnet 5.6, yet one is billed at a slightly higher rate. Its model configuration has `inference_geo` set to `"us"`. Related?**

**A:** Yes, that pin carries a price. `inference_geo` in an agent's model configuration fixes the geography that serves model requests for sessions running the agent. When the pinned value is `"us"`, those model requests are priced at 1.1x the standard rate, the same multiplier that US-only inference has on the Messages API for Claude 4.6 and later models.

An agent with no pin follows the workspace's default inference geo on each request. The value can also be overridden for a single session when that session is created.